When deciding which Zoom Video SDK events a Flutter app should handle first, the suggested priorities are session join/leave, changes in user join/leave/video/audio status, share status, errors and subscribe failures, and events on the chat and command channels. This priority list comes from the Event Handling Pattern example in the video-sdk skill of the Zoom plugin, a partner-built plugin in Anthropic's knowledge-work-plugins GitHub repository.